**Everyone says to call `UnmarshalJSON` and then `param.SetJSON` in the Anthropic Go SDK. Does that recipe apply to every params type?**

There's an exception for values that are themselves unions, such as a single `MessageParam` or a single `ToolUnionParam`. The two-call recipe suits a full `MessageNewParams`. On a union, `UnmarshalJSON` may fill one of the variants, and when it does, the SDK sends that variant instead of the raw JSON you attached. Drop the unmarshal step and call `param.SetJSON` by itself, which needs SDK v1.20.0 or later:

```go
// b holds the stored JSON for one tool
var tool anthropic.ToolUnionParam
param.SetJSON(b, &tool)
```

With no variant filled in, the raw JSON in `b` is what the SDK sends.